**Q: My MCP server is named `localhost:8080`. Why does Claude Sonnet 5.6 refuse the request?**

The colon is the problem. When you use the MCP connector on the Claude API, Claude Sonnet 5.6 returns a 400 error for a server name that is empty, is too long, or includes a character it doesn't support. Read the error message, because it spells out the limits.

A short name built from ASCII letters, digits, hyphens and underscores is safe, and `example-mcp` is one such name. Servers already named that way can stay as they are. For a name you're unsure about, send a request to Claude Sonnet 5.6 that lists that server and see whether it's rejected.